An IT manager at a publishing house has compared every setting twice, the addresses look identical, and an editor still can't reach her Claude seat. He has run out of things to try in Microsoft Entra ID.

For an SSO/SCIM email mismatch on Claude Enterprise plans or Console organizations using SCIM provisioning (not Team plans), he should contact Claude Support when:

- SCIM and single sign-on (SSO) attributes appear identical but people still cannot access their seats.
- He needs confirmation of the email that Claude recorded during SCIM provisioning for specific people.
- Ghost accounts (wrong-email seats) or rogue free orgs need cleanup.
- People hit an out-of-seats error despite available contracted seats.

His case is the first one. The request should include the organization's domain, the affected person's email, and attribute mapping screenshots.